The `elicitation/create` request in the Model Context Protocol (MCP) asks the user for information described by `requestedSchema`. Under SEP-1034 (created 2025-07-22, Final), each property in that schema can carry a `default` that pre-fills its field. This TypeScript example suggests recipients and a CC address for an email reply:

```typescript
client.request("elicitation/create", {
  message: "Configure email reply",
  requestedSchema: {
    type: "object",
    properties: {
      recipients: {
        type: "string",
        title: "Recipients",
        default: "alice@company.com, bob@company.com"
      },
      cc: {
        type: "string",
        title: "CC",
        default: "john@company.com"
      }
    }
  }
});
```

SEP-1034 is a historical record, and the current MCP specification holds the authoritative requirements.